**`count_image_tokens`: Claude's visual token formula in Python**

The Python helper `count_image_tokens` computes how many visual tokens an image costs Claude, at one token for each 28×28 pixel patch:

```python
import math


def count_image_tokens(width: int, height: int) -> int:
    return math.ceil(width / 28) * math.ceil(height / 28)
```

It implements `⌈width / 28⌉ × ⌈height / 28⌉`, with each quotient rounded up before multiplying. Claude checks this value against the model's visual token budget when deciding whether to resize: 1,568 tokens on the standard resolution tier, 4,784 on the high-resolution tier.